**Opening an external editor from agent view's dispatch input**

In Claude Code's agent view, Ctrl+G opens the external editor for the dispatch input by default, whereas Ctrl+X Ctrl+E does not. That second shortcut is a chord, a sequence of keystrokes, and bindings in agent view respond to single keystrokes. To change the key, edit the `Chat` context rather than `Agents`, since the shortcut comes from `chat:externalEditor`. This `~/.claude/keybindings.json` entry binds Ctrl+E to it:

```json
{
  "bindings": [
    {
      "context": "Chat",
      "bindings": {
        "ctrl+e": "chat:externalEditor"
      }
    }
  ]
}
```